If you already reworked tool requests for Claude Fable 5.1, the same restriction applied to Claude Opus 5.5 when it launched on September 22, 2026. Both models answered with a 400 error when `tool_choice` had type `any` or type `tool`. The substitute on Claude Opus 5.5 has two parts used together: strict tool use, and a `tool_choice` of type `auto`.